**Q: Claude Code printed "Prompt is too long · automatic compaction failed:" followed by some other error. I figure I just run `/compact` manually since the automatic one broke?**

Not yet, because `/compact` will fail on that same error until it is fixed. The message has this form:

```text
Prompt is too long · automatic compaction failed: <the underlying error>
```

It means Claude Code ran automatic compaction on this turn and the compaction failed for an underlying reason, such as an unavailable model or an authentication failure. The text after the colon names that reason. Resolve it first, and then compact. Before v2.1.229, Claude Code showed only `Prompt is too long` in this situation, without the cause.